Renaming a script and then running it does not escape Claude Code's privacy mod, which checks scripts for the user's email address and an identity-declaring word. This line is read like any other, and refused when the script holds both:

```
mv fetch.py g.py && python3 g.py
```

Only lines that merely touch files are exempt: each command begins, after plain assignments and one `python -m`, `uv run`, `npx` or `bunx`, with a bare file-handling word, and nothing like `<<<`, `@(`, `>(`, `<(`, a backtick or `$(` (apart from `$(cat <<`) appears. Those words, including git, `gh`, `sed` and `chmod`, form `TOUCH_WORDS`.